**Reference card: when to continue during the `v1beta1` move of self-hosted Claude Managed Agents**

Six steps, run in order, take the sandboxes of self-hosted Claude Managed Agents on Google Kubernetes Engine (GKE) from the Agent Sandbox `v1alpha1` API to `v1beta1`:

1. Get GKE to serve both APIs.
2. Edit each sandbox values file.
3. Switch each environment.
4. Store every object as `v1beta1`.
5. Record `v1beta1` as the only stored version.
6. Update owner references.

A check of the migration follows. A cluster already on 1.37.2-gke.1325000 or later needs recovery and must not start with this move. Three steps have an explicit signal for going on.

**After step 1.** Proceed the moment this command comes back without an error:

```bash
kubectl -n cma get sandboxes.v1beta1.agents.x-k8s.io,sandboxclaims.v1beta1.extensions.agents.x-k8s.io,sandboxtemplates.v1beta1.extensions.agents.x-k8s.io,sandboxwarmpools.v1beta1.extensions.agents.x-k8s.io
```

A `conversion webhook` error during the first few minutes calls for a retry.

**After step 3.** The `helm upgrade` of the sandbox chart has to succeed before you go on. One failure has a prescribed answer: when the only problem is a conflict on `.spec.replicas`, run the whole step again with `--force-conflicts` on the Helm command.

```bash
kubectl -n cma delete sandboxwarmpools --all
helm upgrade cma kubernetes/chart --namespace cma -f cma-values.yaml --wait --force-conflicts
kubectl -n cma rollout restart deployment
```

Substitute the environment's own namespace, Helm release, values files and `--set` options.

**After step 4.** This step loops over every sandbox, claim, template and warm pool in the cluster and sends each one an empty merge patch, `--type=merge -p '{}'`. If a patch is refused, correct what caused the refusal. Keep rerunning the loop until each output line ends in `patched (no change)`. Step 5 waits for that result, since Kubernetes won't confirm it for you.